**What the Python Claude Agent SDK does when the primary model is unavailable**

If the primary model is unavailable, the Python Claude Agent SDK can switch to another model automatically. Release 0.1.7 introduced this behavior with two aims: improved reliability and parity with the TypeScript SDK. The substitute is called a fallback model, and the feature is known as automatic fallback model handling.